Keeping agent and environment definitions in version control is the recommended way to manage them in Claude Managed Agents. An agent is the persisted configuration that sessions reference, and an environment is the template for provisioning a container. Each is written as a file, and the files are synced either manually or from CI. The command that performs the sync is `ant apply`, part of the `ant` CLI.